An integration that lets Claude Haiku 4.5 operate a computer needs more than a new model ID to run on Claude Haiku 5.5. The `computer-use-2025-01-24` beta header comes out. The request and agent loop get the changes that belong to migrating from `computer_20251124`. If the environment cannot zoom, `"configs": {"zoom": {"enabled": false}}` is added, because zoom starts out on. The `tools` entry in the Messages API request, formerly `computer_20250124`, becomes the toolset declaration:

```json
{"type": "computer_toolset_20260801"}
```